**Program lookup on Windows in Claude Code 2.1.321**

Claude Code on Windows starts some programs itself, git being one example, and version 2.1.321 changed how it finds them. The lookup now skips relative PATH entries, UNC PATH entries and links onto a network share. It also picks up PATH changes that come from settings. The changelog marks this entry as specific to Windows.